Code artifacts survive the deletion of the claude.ai chat they came from. That holds whether Claude produced the artifact during the conversation or a user made it by sharing the conversation's content. A Claude Enterprise organization that wants those artifacts gone makes an additional Compliance API call, to the Delete code artifact endpoint, since removing the chat does not cover them.